**The ` ```! ` fenced block in Claude Code skills**

A fenced code block opened with ` ```! ` is the multi-line form of dynamic context injection in a Claude Code skill. Dynamic context injection runs shell commands before the skill content is sent to Claude and substitutes their output. Use the fenced block in place of the inline `` !`<command>` `` form when the commands span several lines.

````markdown
## Environment
```!
node --version
git status --short
```
````

Claude then receives the Node version and the short Git status under the "Environment" heading.